**Worked example: reading a NetSuite ERP scope in Claude for Manufacturing**

The `erp-scope.md` reference of Anthropic's Claude for Manufacturing plugin includes a sample of what the `onboarding` skill records about a plant's ERP. Three of its entries read:

```markdown
- **Parts:** item ID prefix `PN-` - confirmed 2026-10-14
- **Cost fields:** standard cost - not used (Standard Costing off) - average
  cost `averagecost` - last purchase `lastpurchaseprice` - purchase price
  `cost` (equals sell price on all 10 parts: not a cost basis)
- **RFQ stale after:** 5 business days (default, not plant-set)
```

**Parts.** This line exists because ERP accounts are usually shared with other businesses, customised field by field, or both. The reference's authors describe one NetSuite account in which 10 of 515 items were the plant's parts and the remainder were coffee and retail. The prefix carries a confirmation date because the user confirms scope answers; a pattern alone does not count.

**Cost fields.** NetSuite's usual read order is `standardcost`, `averagecost`, `lastpurchaseprice`, then `cost`. The first applies only with Standard Costing on, and here it is off. The last was rejected under a check that the skill gives Claude: a cost field that equals the latest sales order price on every item is really a price, and quoting from it gives zero margin. Claude is told to say so and not record it as a cost basis. A field that was blank on every item would instead be recorded as empty, not missing.

**RFQ staleness.** An RFQ is a request for quotation, and this value is how many business days an inquiry may wait on the customer before it is stale. The sample plant has given no number, so the default of 5 business days appears with its label. The variable `MFG_RFQ_STALE_DAYS` overrides it, like the rate variables.